**Q: A colleague mentioned that some compliance company built an AI research agent on Claude in about two weeks. Is that right, and which company was it?**

Yes, that was Parcha, which makes AI compliance tools for banks and fintechs. According to Anthropic's customer case study, Parcha used the Claude Agent SDK to develop a fully agentic open-source intelligence research product in two weeks. The product is meant for compliance analysts, who research businesses and individuals as part of due diligence. The case study describes it as essentially "Perplexity for AML compliance," where AML stands for anti-money laundering. The same two-week figure appears in the case study's title, "How Parcha built a universal customer diligence agent in two weeks with Claude Agent SDK."